**Q: What does setup involve for Claude for small business?**

There are three steps. First, connect your tools: CRM, accounting, email and payments each link in one click, and you can start with one and add the rest when you're ready. Second, install the Small Business plugin, pick which workflows Claude handles, and set when each one runs, such as every Monday, at month-end, or when a new lead comes in. You turn the workflows on once. Third, approve what matters. Claude shows its plan before it acts, and you choose how often it asks for approval. Anthropic also provides a setup guide that walks you through connecting your first tools and running your first workflow.